**Four `create` calls side by side (Admin API, Python)**

The Admin API's creation methods under `client.beta.organization` look alike but come with different conditions.

| Call | Makes | Condition |
| --- | --- | --- |
| `workspaces.create` | A workspace | Not among the OAuth-only endpoints |
| `external_keys.create` | A registered customer-managed encryption key (CMEK) | Client differs on Claude Platform on AWS |
| `service_accounts.create` | A service account | `org:admin` OAuth token required |
| `federation.issuers.create` | An issuer for workload identity federation (WIF) | `org:admin` OAuth token required |

```python
ws = client.beta.organization.workspaces.create(name="Production")

key = client.beta.organization.external_keys.create(
    display_name="prod-key", geo="us",
    provider_config={"type": "aws", "kms_arn": "arn:aws:kms:..."},
)

sa = client.beta.organization.service_accounts.create(
    name="inference-worker", organization_role="developer"
)

issuer = client.beta.organization.federation.issuers.create(
    name="github-actions",
    issuer_url="https://token.actions.githubusercontent.com",
    jwks={"type": "discovery"},
)
```

The workspace call passes just a `name`, and the returned `id` is what later calls refer to. The key call labels its object with `display_name` rather than `name`, adds a `geo`, and describes an AWS key in `provider_config` by its KMS ARN. Registering an AWS key is a separate matter from running on Claude Platform on AWS, where this client form does not apply.

The service account receives an `organization_role`. The issuer shown is the one for GitHub Actions, defined by its `issuer_url` and a `jwks` setting of type `discovery`. Both endpoints reject API keys. Supply the OAuth token in `ANTHROPIC_AUTH_TOKEN`, and remember that the SDK uses the API key when `ANTHROPIC_API_KEY` is set too.

No call creates the organization here; `client.beta.organization.retrieve()` reads its info. Every other SDK language offers these operations in the same shape.